**Four mistaken assumptions about Claude Managed Agents sessions**

A session in Claude Managed Agents (beta, header `managed-agents-2026-04-01`) is an agent instance within an environment. Newcomers often carry the following beliefs into their first integration.

**"The session drives itself."** The session is a state machine that records progress, and events are what cause execution. Create one without `initial_events` and it is registered with no work started. It waits for a user event, unless the first event was included in the create request through `initial_events`.

**"Async tools are only a flag, and my client stays the same."** The flag is simple. In Python, it is set at creation:

```python
session = client.beta.sessions.create(
    agent=agent.id,
    environment_id=environment.id,
    async_tools={"type": "enabled"},
)
```

Java and PHP call the field `asyncTools`; C# and Go call it `AsyncTools`. With it enabled, the agent keeps working and can reply to messages while tool calls are in progress. It also alters the way your client answers tool calls, so study that behavior before enabling it.

**"I can decide on a spending cap once I see how the session goes."** The `budget` object has to be present in the create request. After that it may be changed or removed, but a session that began without a budget can never have one added.

**"A cap cuts the model off mid-request."** The cap is checked between model requests. The one that crosses it runs to completion, the session then pauses and goes idle with the stop reason `budget_reached`, and the final list cost (consumption priced at public list rates) may be a fraction over the cap.

Amazon Bedrock users should confirm which of these features apply, because some don't and most samples need changes there.